**Q: Valid values for `type` on a BigQuery schema field?**

The API reference in the bigquery-api skill, which belongs to the bigquery plugin in Anthropic's `claude-tag-plugins` repository, lists fifteen values for a schema field's `type`. They are `STRING`, `INT64`, `FLOAT64`, `NUMERIC`, `BIGNUMERIC`, `BOOL`, `BYTES`, `DATE`, `DATETIME`, `TIME`, `TIMESTAMP`, `GEOGRAPHY`, `JSON`, `RANGE` and `RECORD`.

`RECORD` is the struct type, and it carries its own nested `fields`. The list has no array entry, because an array is written as any of these types with `mode: "REPEATED"` on the field. You use these values in the `schema` of a table, for example when creating one with `POST /projects/{p}/datasets/{d}/tables`.